Beta headers open up experimental features and new model capabilities that have not yet become part of the standard Claude API. One example is `compact-2026-09-04`, the header required for keep-tail compaction, which summarizes older conversation turns and keeps the recent ones word for word on select models. The Python SDK accepts the value in the `betas` list of a beta Messages call:

```python
response = client.beta.messages.create(
    model="claude-opus-5-6",
    max_tokens=8192,
    betas=["compact-2026-09-04"],
    messages=history,
)
```